**Q: What problems is Harness Loop's reviewer agent looking for?**

Five kinds. The reviewer agent in Harness Loop by Thinh Le reviews the change set for correctness, contract fidelity, duplication, convention drift and guardrail breaches. It is used after implementation and owns stage 4, review, in the plugin's five-stage process for AI coding agents.

Two of those items connect to earlier steps. Exact contracts are settled by the architect agent in stage 2 and built against by the builder agents in stage 3. A project's guardrails are recorded, along with its facts, when you run `npx @thinhledev/harness init` in the project.